Per-model testing of an Agent Skill uses one consideration for each Claude model family:

| Model | Character | Question to ask |
|---|---|---|
| Claude Haiku | Fast, economical | Does the Skill provide enough guidance? |
| Claude Sonnet | Balanced | Is the Skill clear and efficient? |
| Claude Opus | Powerful reasoning | Does the Skill avoid over-explaining? |

The questions differ because a Skill's effectiveness depends on the underlying model. An author checks the rows for every model that the Skill is planned for.